**Q: What should I have thought about before asking skill-creator to build a new skill?**

Prepare for the four questions in its "Capture Intent" step, the opening stage in which Claude works out what you want. The `skill-creator` skill in the anthropics/claude-plugins-official repository lists them like this:

1. What should this skill enable Claude to do?
2. When should this skill trigger? This means the user phrases or contexts that should bring it into play.
3. What's the expected output format?
4. Should test cases be set up to verify that the skill works?

On the last question, Claude suggests a default based on the type of skill, and the decision is yours.